For a vault managed by the public beta Anthropic Terraform provider, the `anthropic-beta` header always carries `managed-agents-2026-04-01`, along with the values from the provider's `betas`. A configuration that needs further header values for one particular vault can supply them on the resource. The place to list them is the optional `betas` argument of `anthropic_beta_vault`, whose entries are sent in addition to the others.